The React Native Meeting SDK skill is part of the partner-built Zoom plugin in Anthropic's knowledge-work-plugins GitHub repository, a Claude plugin for planning, building and debugging Zoom integrations. Its list of primary sources names a local archive analysis of the Zoom Meeting SDK React Native package at version 6.7.2. Alongside that analysis, the skill drew on Zoom's React Native Meeting SDK docs at https://developers.zoom.us/docs/meeting-sdk/react-native/ and on Zoom's reference for the React Native modules at https://marketplacefront.zoom.us/sdk/meeting/reactnative/modules.html.